**Q: In the Claude Code panel for my IDE, auto mode used to print a warning about billed classifier requests that I couldn't respond to. Can I do anything about it now?**

Yes. Claude Code 2.1.281 added a Continue/Stop prompt that appears when auto mode falls back to billed classifier requests. It replaced the earlier warning line, which offered no way to answer. The prompt gives you two choices at that point, Continue or Stop. Although the changelog files the entry under its VSCode label, the prompt was added to both the VS Code panel and the JetBrains panel.